`"hillclimb/v2"` is the value of the top-level `schema` field in `state.json`, the file an adapter hands to the renderer in Claude Platform's hillclimb eval reports. The dialect of the file is JSON. Field names use `snake_case`, as in `perf_fields` or `best_variant`, and arrays preserve their order, which matters for `variants`, where the baseline is listed first.

```ts
{
  schema: "hillclimb/v2",
  metrics: Metric[],
  variants: Variant[],
  examples: Example[],
}
```